**Q: How do I turn off a Claude Tag bundle for one place?**

Open the bundle's page from the **Bundles** tab at `claude.ai/admin-settings/claude-tag`. Under **Where it applies**, turn off the switch for the place you want to drop, such as **Slack** (every connected workspace and channel), a workspace, or a channel. For a workspace or a channel there is an alternative: open that place's row menu and choose **Remove from bundle**. Either way, select **Save changes** afterward.

Two things can make Claude look unchanged. Removing a bundle from a channel removes only that channel's additions, so bundles on its workspace or on **Slack** still apply. A thread that is already running also keeps the skills, plugins, and custom instructions it started with.